For weeks, a property management firm's only developer has pasted screenshots into team chat whenever a tenant-messaging agent gets flagged for risky behavior. Two colleagues would prefer to look for themselves, and the developer isn't sure how they would log in or what each person could view.

The firm runs a self-hosted Claude Managed Agents server, and that server has its own console. Using it involves setting up sign-in. Anthropic's guide "Use the console on your server," at https://platform.claude.com/docs/en/managed-agents/self-hosted/console, covers that setup and explains who sees what in the console, which answers both of the developer's questions.

The console also matters for risk detection, the feature in which Claude reviews agent sessions daily and flags risky acts. Its **Run check** button starts a check immediately. The developer should read who sees what before bringing colleagues in, then set up sign-in as the guide describes.